For legal summarization on the Claude API, Claude Opus 5.6 is Anthropic's recommended first choice. The reason is that summaries of legal documents have to be accurate. There is one stated case for trying something else: documents that are large enough, or numerous enough, for cost to become a concern. In that case the suggestion is a smaller model, and Claude Haiku 5.5 is the example Anthropic gives.